Amara is a freelance translator who asks Claude about her schedule every day, thanks to the Google Calendar connector. Her deadlines and client notes live in a different online service, and she keeps retyping them into the chat so that Claude can take them into account.

What she needs is another connector, which is the link between Claude and an outside service. The Google Calendar connector deals with meetings, attendees, availability and events. For any other service, a person finds a connector for that service in Claude's Connectors directory and connects it.

Amara goes to the Connectors directory at https://claude.ai/customize/connectors in claude.ai, the same place where she found Google Calendar. She looks there for the service that holds her deadlines, and if the directory has a connector for it, she connects that one too.